Code execution calls made for dynamic filtering in Claude's web search tool have no charge of their own beyond standard token costs. Dynamic filtering, found in `web_search_20260209` and later versions, runs web search from inside code execution so that Claude can filter the results before they reach its context window. The Claude API provisions that code execution automatically for the request, and using it this way adds nothing past the usual token costs.